# Incident review: an Azure Functions app lost Claude API access after an identity change

This practice scenario traces a failure in Workload Identity Federation, where a workload exchanges a Microsoft Entra token for an Anthropic access token.

**Setup.** The function app had a system-assigned managed identity enabled and one user-assigned identity reserved for Claude. Either kind works for federation. The Anthropic federation rule, which matches token claims, named the user-assigned identity's Object (principal) ID, copied from the **Overview** page of the managed identity resource. That GUID is what a token reports in both `oid` and `sub`.

**Change.** A colleague attached a second user-assigned identity and deployed new token code. It read the URL from `IDENTITY_ENDPOINT`, sent `X-IDENTITY-HEADER` with the value of `IDENTITY_HEADER`, and used `api-version=2019-08-01`. All of that is correct for Functions, App Service and Container Apps, where the Instance Metadata Service (IMDS) is unreachable. The code dropped `client_id`.

**Effect.** The local endpoint reported no error. It fell back to the system-assigned identity, whose object ID did not satisfy the rule's `oid` match. Had no system-assigned identity been enabled, the token request itself would have failed once two user-assigned identities were attached.

**Rejected fixes.** Matching `azp` in place of `oid` changes nothing here. In v2.0 tokens `azp` is the caller's client ID, unique to each managed identity and therefore equivalent to `oid`; it helps when several workloads share one app registration. Adding `tid` was also dismissed, as it offers only defense in depth on top of an issuer URL that already pins the tenant.

**Fix.** The token request now includes `client_id=<IDENTITY_CLIENT_ID>`, which Azure recommends specifying always.